Claude can serve as the content moderation tool in a developer's own Claude API deployment. Anthropic lists using Claude for content moderation as an Advanced Safeguard, the third of its four tiers of suggested strategies. In this role Claude marks prompts as harmful, and those marks can feed the internal human review system that Anthropic describes in its Comprehensive tier.